**`SdkMcpTool` (Python Agent SDK)**

`SdkMcpTool` is the Python Agent SDK dataclass that defines an SDK MCP (Model Context Protocol) tool created with the `@tool` decorator. `name` is the tool's unique identifier, and `description` is human-readable text. `input_schema` supplies the schema for input validation. `handler` is the async function that executes the tool. The last field, `annotations`, is optional.

```python
@dataclass
class SdkMcpTool(Generic[T]):
    name: str
    description: str
    input_schema: type[T] | dict[str, Any]
    handler: Callable[[T], Awaitable[dict[str, Any]]]
    annotations: ToolAnnotations | None = None
```